**Q: My Claude Enterprise custom role was given the Analytics permission, but I've been through organization settings twice and can't find an Analytics page. Is it broken?**

Probably not, because the page isn't in organization settings. You reach it through Analytics in the user menu.

The Analytics admin permission has only a View level; there is no Manage option for it. It covers usage analytics, Claude Code analytics, feature adoption metrics, and surveys, which you can both create and view. If you still can't get in, check that your member role is set to "Custom," since admin permissions from custom roles apply only to those members. Role changes may also take up to 15 minutes to take effect, and you may need to refresh your browser.